**Getting a validation error when I resume a paused Claude API turn. My resume helper sends only `model`, `max_tokens` and `messages`. What's missing?**

The `tools` array. A `pause_turn` stop reason means the Claude API paused its server-side loop partway through a long turn, and the paused content can end with a `server_tool_use` block whose tool hasn't been executed yet. When the continuation doesn't define that tool, the API answers with a validation error.

Have the helper send the same tools that the original request used. If the first request enabled web search like this, the continuation needs the same definition:

```json
[{"type": "web_search_20250305", "name": "web_search", "max_uses": 10}]
```